Rosa manages pricing content and product copy for a toy brand, and she is nervous about letting an AI assistant touch live listings. One mistaken bulk edit could spread wrong details across thousands of products.

Merchkit addresses this in its Claude marketplace listing under safe agent operation. According to Merchkit, every write tool in its plugin for Claude previews the exact change before it applies, and nothing is written until the user confirms. A write tool here is one that creates or changes data in the catalog. In practice, if Rosa asks Claude to update a set of attribute values, she first sees the precise change that would be made. The catalog stays as it was until she approves it, and if the preview looks wrong she does not confirm.